**Claude saw the rejected request anyway, right?**

*My Messages API request with async tools failed with `was sent after the call ended`. I'll delete the extra result, but I assume Claude already read it when I sent it.*

It didn't. The API returns this 400 error before it calls Claude, and once you drop the result, its output never reaches Claude. The same goes for text, images or documents that you strip from beside `tool_reference` blocks to clear `cannot be mixed with other content`.

Decide whether Claude still needs what you removed. If it does, deliver it through a later tool call, for example a call to a tool that reports the work's status. Attaching it to the old call won't work, because a call accepts no more results after its final one.